**Briefing: long-term memory for commerce agents**

*Basis: "A guide to the anatomy of effective commerce agents," Anthropic, September 2, 2026, by Ali Shazal and Matthew Koen.*

**Position.** Long-term memory means the facts that should survive across sessions. The guide describes it as a system the team builds, with three parts: storing, writing and reading. It belongs in the company's systems, not in the model.

**Storage.** A flat markdown profile works when profiles are small and the agent is the only reader. Most production commerce agents outgrow it, and the practical replacement is the database the company already operates. Such a database stays queryable as the store grows, supports deterministic behavior on specific attributes, and joins to existing user data.

**Record shape.** Each fact is a small typed record with four parts: a key (such as `shoe_size`, `default_store` or `preferred_report_cadence`), a short value, a category, and the session it came from. The team decides some keys up front for every user. The extractor, the agent that pulls facts from conversations, discovers the rest.

**Merchant agents.** Memory is keyed by person rather than by account, because operators often share merchant logins. Reads respect each operator's permissions, so a store manager's agent should not recall a fact that a district manager stated.

**Data handling.** Commerce memory holds personal data, the facts worth remembering are often the most regulated, and rules differ between jurisdictions. The guide lists four practices:

- Decide which types of memory to hold, and enforce that with a validator at the write path rather than in the prompt alone.
- Let users see, correct and delete what is stored, with deletion wired into account-deletion and data-request flows.
- Set a retention period, since a preference from a few years ago is likely outdated.
- Make memory a per-deployment switch, so regions that cannot take on these obligations can run without it.